**Does Anthropic's knowledge-work-plugins repo have anything for someone building a Zoom bot? I keep getting lost in the token types.**

Yes. The knowledge-work-plugins GitHub repository contains a Zoom plugin under `partner-built/zoom-plugin`. It is a Claude plugin for planning, building and debugging Zoom integrations, and it helps you choose the right Zoom surface, shape an implementation and debug failures. For your problem, look at its meeting-sdk skill, which includes a bot authentication reference at `skills/meeting-sdk/references/bot-authentication.md`. That reference explains the three credentials involved when a bot joins a Zoom meeting through the Meeting SDK: JWT signatures, ZAK (Zoom Access Key) tokens and OBF (On-Behalf-Of) tokens. Its stated aim is to clear up the confusion among the three.